**Is there a Claude plugin that can look over my Google Ads account and tell me what to fix?**

Yes. The Claude marketplace lists one called Google Ads Optimizer - Automations.app, which is made by Automations.app. Its listing describes three jobs: auditing Google Ads campaigns, validating conversion tracking, and prioritizing profitable improvements. The plugin works from two kinds of input, either exports or authorized read-only reports, so those are what you would bring to it. Its skills include google-ads-audit, which runs the audit itself, and google-ads-conversion-qa, which diagnoses inaccurate or missing conversions.